The Claude bash tool is eligible for zero data retention and for HIPAA readiness. It is a client-side tool, meaning the commands Claude requests run in the developer's own environment. The zero data retention eligibility has a condition: restrictions apply to Covered Models. The applicable endpoint for this data handling status is `/v1/messages` used with the `bash` tool.